**We're about to take a Claude travel assistant from demo to production. No language instructions anywhere so far. What should change?**

State the reply language explicitly. With no instruction, Claude infers which language to answer in from the conversation itself. A production application should name the target language instead of depending on that inference.

The most reliable place for the instruction is the system prompt, the text passed in the `system` parameter of a Messages API request. An instruction there stays stable across every turn, so it still applies many messages into a trip-planning chat. For a travel assistant serving Italian customers on Claude Opus 5.6 (`claude-opus-5-6`), a system prompt line such as "Always respond in Italian, regardless of the language the user writes in." does the job.